A developer maintaining a Rust service that summarizes shipping manifests bumps a dependency from 0.1 to 0.2 and finds that calls to Claude no longer compile. She also wants a complete list of available methods without guessing at names.

The breakage is something to plan for. The Claude API Rust SDK, published as the `anthropic` crate, is in beta, so a minor release such as 0.1 to 0.2 can change its interface.

The reference she needs is already on her machine. Once the crate is installed, its source sits under `~/.cargo/registry/src/`. Inside it, `api.md` lists every method the SDK offers, and the `examples/` directory holds complete programs. She can look up the method she was calling in `api.md`, then compare her code with a working program in `examples/`.